An engineer on a treasury team is reading Claude's tool calls and wants to know how it locates the export it just started among all the company's past files.

The tres-report-create skill, part of the TRES Finance plugin for Claude Code, uses one lookup both to verify that a report exists and to poll it. It queries `report` with the exact `exportName` from the trigger, `ordering` set to `"-created_at"` and `limit` set to 1:

```graphql
query($name: String, $ordering: String, $limit: Int) {
  report(name: $name, ordering: $ordering, limit: $limit) {
    results { id name status link reportSize exportFormat createdAt }
  }
}
```

```json
{ "name": "<the exportName from Step 1>", "ordering": "-created_at", "limit": 1 }
```

That is the polling version, where Step 1 is the trigger. The verification step right after the trigger uses the same arguments but selects only `results { id name status }`.